Reading `async_tools` on a Claude Managed Agents session response tells you whether that session has async tools, the mode in which the agent keeps working while tool calls run. This is the check to make when your code handles a session that it did not create. All session responses carry the field, with one exception: a self-hosted Claude Managed Agents server omits it.